Leads that nobody has followed up yet, along with the last 7 days' new leads and contacts and their source, owner and stage, appear when a user of the Windsor.ai for CRM & Pipeline plugin for Claude runs:

```
/new-leads
```

For a breakdown of the CRM pipeline by stage, value and owner, drawn from ActiveCampaign, Zoho, GoHighLevel, Pipedrive, Salesforce or HubSpot, the command is:

```
/pipeline-report
```